**Why async? I noticed my tools become coroutine-style functions in Claude's sandbox and wondered what that buys.**

It makes parallel calls possible. In programmatic tool calling on the Claude API, any tool that allows a code execution caller is exposed to Claude's code as an async Python function, so the code can start several calls together with `asyncio.gather`. The functions are awaited with top-level `await`. For a tool named `query_database`, two calls in parallel could look like this:

```python
import asyncio

east, west = await asyncio.gather(
    query_database({"sql": "<sql>"}),
    query_database({"sql": "<sql>"}),
)
```

Each call takes one dict and returns a string. The tool definition needs `"allowed_callers": ["code_execution_20260120"]`, and the request needs the code execution tool at `code_execution_20260120` or later.